**The `error` field of a deployment run**

`error` is a top-level field in the response of Get Deployment Run, a beta Claude API endpoint for Managed Agents. A deployment run records the success or failure of session creation for one deployment execution. The `error` value is an object with two members, `message` and `type`, and the example uses the type `"environment_archived_error"`:

```json
"error": {
  "message": "message",
  "type": "environment_archived_error"
}
```